Omar, a data analyst, keeps two sets of reference pages open while he works with his AI agent: the documentation for Postgres and the documentation for Tiger. Whenever a question comes up, he looks for the answer himself and pastes it into the conversation. He would prefer that the agent do the lookup.

The pg-aiguide plugin in the Claude marketplace is meant for that. Its one-line summary reads "Search pg and Tiger docs, learn database skills", where "pg" stands for Postgres. With the plugin, an agent can search both bodies of documentation, and it can also learn database skills. The tools that pg-aiguide lists for the agent are `search_docs` and `view_skill`.

Omar can find it at claude.com/marketplace/plugins/pg-aiguide, where the page offers an "Add to Claude" link.